For weeks, a genealogy assistant reused its long family-records prompt cheaply. Now the count of tokens read from cache comes back as zero, and the developer cannot recall changing anything. The number is `usage.cache_read_input_tokens` in the Claude API response, and staring at it will not help: it shows that prompt caching stopped delivering, with no indication of what changed.

Cache diagnostics is the feature to turn on. It compares a request with the one before it and says where the two diverged. The developer includes a `diagnostics` object on every request, with `"previous_message_id": null` on the first turn and the previous response's `id` on later turns. The response then carries its own `diagnostics` field with the finding. Cache diagnostics is stable on the Claude API and on Claude Models on Google Cloud (Anthropic managed).